**Worked example: a Pro subscriber's afternoon with Claude Code 2.0.65**

On December 11, 2025, a developer named Priya, who had a Pro plan and worked on macOS, updated to Claude Code 2.0.65, released that day. Her job was to split a large module into smaller files.

She began typing a prompt and decided halfway through that she wanted Opus 4.5. Version 2.0.65 had just added model switching while writing a prompt, so she pressed option+p. A colleague on Linux or Windows would have used alt+p.

Her subscription covered the model. When 2.0.51 added Opus 4.5 on November 24, 2025, Pro users were offered extra usage to purchase for access to it. Version 2.0.58, on December 3, had since made Opus 4.5 part of the Pro subscription.

Priya worked in plan mode, and the first plan put the new files in a folder she did not want. She rejected it and typed a correction: keep everything under `src/billing`. That feedback input, shown when rejecting a plan so that users could tell Claude what to change, had been added in 2.0.57 on December 3, 2025.

With the revised plan accepted, an agent worked in the background while she carried on with other edits. Background agents dated from 2.0.60 (December 6, 2025). The test suite, a bash command, could run asynchronously as well, because 2.0.64 (December 10, 2025) had allowed agents and bash commands to run that way and to send messages that woke up the main agent.